**My coding agent starts read-only, then gains a file-writing tool once the user approves its plan. It runs on Claude's beta tool runner in TypeScript. What do message threads mean for that design?**

They block the change unless you plan for it. On platforms that support threads, SDK releases with the thread helper run the tool runner on a message thread (beta) by default, and `system` and `tools` are fixed on a thread. Choose one of two fixes:

- Create a new runner at approval time, which starts a new thread.
- Turn the thread off at creation: `toolRunner({ ..., thread: false })`, or `tool_runner(..., thread=False)` in Python.

If the conversation carries over, watch for old `thinking` and `redacted_thinking` blocks. On models such as Claude Opus 5.6, the changed tools invalidate them and a new thread's create request can return a 400 unless you omit them.